**The `--comment` flag of `/code-review`**

`--comment` tells Claude Code's `/code-review` command, which reviews changes for correctness bugs, to post its findings as part of the review. The form depends on the platform. On a GitHub pull request, the findings appear as inline comments. On a GitLab merge request, they are posted as a single note. A target such as a pull request number goes after the flag:

```text
/code-review --comment 1234
```